**How to keep fast mode working by moving from Claude Opus 4.8 to Opus 5.5**

Developers whose apps call Claude Opus 4.8 in fast mode have a deadline of November 30, 2026. Anthropic announced in its changelog on October 30, 2026 that fast mode is deprecated for this model and ends on that November date. A request uses fast mode when it carries the setting `speed: "fast"`.

**Step 1: find the affected requests.** Search the app for requests that combine two things: the model `claude-opus-4-8` and the setting `speed: "fast"`. That combination is the one covered by the removal. Once fast mode for Claude Opus 4.8 has ended, these requests come back with an error, which means an app that keeps sending them unchanged will begin to fail.

**Step 2: change the model.** In each affected request, swap the model identifier for the one belonging to Opus 5.5, the model that Anthropic names as the migration target.

Old identifier:

```
claude-opus-4-8
```

New identifier:

```
claude-opus-5-5
```

**Step 3: leave the speed setting alone.** Anthropic's instruction is to keep this setting as it is:

```
speed: "fast"
```

After these steps, the request names `claude-opus-5-5` and still asks for fast mode with the same setting it used before. Only the model value differs between the old request and the new one. Making the change by November 30, 2026 avoids the error that fast requests to Claude Opus 4.8 return after the removal.